**The "Set version in server.json" step**

"Set version in server.json" is an optional step in the GitHub Actions workflow that publishes a server to the MCP Registry (currently in preview). It strips `refs/tags/v` from `GITHUB_REF` to get the version number, then uses `jq` to write that value into the `version` field of `server.json`. It belongs before `./mcp-publisher publish`, and the example workflows ship it commented out.

```yaml
- name: Set version in server.json
  run: |
    VERSION=${GITHUB_REF#refs/tags/v}
    jq --arg v "$VERSION" '.version = $v' server.json > server.tmp && mv server.tmp server.json
```